# Troubleshooting a Claude Data Export

A Claude data export is requested with the "Export data" button under Settings > Privacy and delivered as an emailed download link. These entries cover the points where it can go wrong.

**The "Export data" button is missing on a Team or Enterprise plan.** Members can export their own chats only after an organization Owner or Primary Owner turns on "Allow members to export their own data". Ask an owner whether the setting is on.

**No email has arrived.** Generating the export can involve a small delay. The message goes to the address associated with your Claude account, so check that inbox.

**The link won't download anything.** Downloading requires being signed in to your account. The link also lasts just 24 hours from creation and may work a single time. If it has expired, repeat the export process to get a new one. A link emailed because a personal account closed can't be replaced this way; contact Support soon in that case.

**Only a small file named `manifest.json` downloaded.** That file holds the links to your data. Open it, stay signed in to the same account, and open the links one by one, letting each download finish before starting the next.

**Files overwrote each other during unzipping.** Some newer chats may come in a separate ZIP file, and a large export may spread its artifact list over several ZIP files. Files can share names, so give every ZIP its own folder.

**A newer chat looks incomplete.** In chats delivered in that separate ZIP file, long tool results may be shortened and some details left out.